At each of its four approval gates, the `rfq-to-quote` chain in Anthropic's Claude for Manufacturing plugin needs a rule for the scope of an approver's yes and a way to report the point where work halted. Both are found in `../../shared/approval-gates.md`, which Claude is told to load every time a gate comes up. A separate question is why the Sales command-center page, which shows commercial performance for the period, never counts as a write to a system. That one is answered in `../../shared/command-center.md`.